Priya maintains a sign-up tool for a community sports league. It runs on an MCP server built on v1 of `@modelcontextprotocol/sdk`, and it keeps receiving blank names, malformed email addresses and ages like 4.5. She wants these rejected with a message that says what is wrong.

The Node/TypeScript MCP server guide in the mcp-builder skill of the anthropics/skills repository handles this with Zod, a library for runtime type validation. That guide covers SDK v1 and is meant only for projects already on v1. A schema is built with `z.object({...})`, and each field chains validators that accept a custom error message:

```typescript
import { z } from "zod";

const CreateUserSchema = z.object({
  name: z.string()
    .min(1, "Name is required")
    .max(100, "Name must not exceed 100 characters"),
  email: z.string()
    .email("Invalid email format"),
  age: z.number()
    .int("Age must be a whole number")
    .min(0, "Age cannot be negative")
    .max(150, "Age cannot be greater than 150")
}).strict();
```

An age of 4.5 now fails with "Age must be a whole number".